**Q: How do I let Claude Science code in the virtual machine on my computer reach a website it can't get to?**

Add the site to your settings, then start a new chat. Where you add it depends on your plan:

- **Team and Enterprise:** an Owner adds the site in **Organization settings > Capabilities** (claude.ai/admin-settings/capabilities).
- **Other plans:** add it yourself in **Settings > Capabilities** (claude.ai/settings/capabilities).

Check your app version before you begin, because adding sites needs Claude desktop app version 19.9903.1 or later. List each site by name. In a chat, choosing **Any website** or **All domains** lets the virtual machine reach only package sites.